**What's the fallback when Claude Fable 5.2 ignores my "keep me posted" instruction halfway through a long turn? Should I just reword the prompt again?**

Handle it in your agent loop. Asking in the system prompt is the first step for getting progress updates (the short notes Claude writes between tool calls), but a turn can go quiet anyway. Anthropic's documented pattern, called "Reminding a quiet agent to send progress updates," has two parts:

1. Count the tool-calling steps that pass without an update.
2. Send a turn-scoped system message that asks Claude for one.

To tell silent steps apart, use the Messages API with `thinking.display` set to `"updates"` and the `thinking-display-updates-2026-08-18` beta. With that setting, a thinking block that has text is a progress update. Claude Fable 5.2 may also put a short remark in a text block instead.